A design agency uses its Claude Team plan's pooled API credits to power a brand-copy tool. Mid-month, the admin adds a seat for a new hire and sees no change in the balance. She also plans to remove a departing contractor's seat and wants to forecast the effect.

Seats added to a Team plan count from the next billing month's credit. With three Standard and two Premium seats, the pool is $260 USD, and adding a Premium seat makes next month's credit $360 USD. Removed seats remain on the plan until it renews, so the credit might be lower after the renewal. Whatever the seat changes, the pooled balance stays capped at $500 USD a month, so a sixth Premium seat on an all-Premium team adds nothing.